While reading through manifests for a hospital-supply ordering tool, an engineer notices that most container images match his list of checked digests, but one carries a digest from his own build. His network sends outbound traffic through a forward proxy, and he wonders whether the mismatch is a problem.

He is reviewing `rendered.yaml`, the file that `helm template` produces from the Claude Enterprise MCP tunnel chart. The check at this stage is to go through each `image` entry and confirm that it has a digest he verified. One exception applies: an image that he built on top of a verified image for a forward proxy has his own digest. If the unmatched entry is that image, its digest is expected. Every other `image` in the file should match a verified digest before he installs the chart.